**Code review: a Python cost table for Claude Mythos 5**

A pull request adds this Python table to estimate spending on Claude Mythos 5, the model offered only to organizations verified through Anthropic's verification programs. Prices are in dollars per million tokens.

```python
PRICES = {"claude-mythos-5": {"input": 10, "output": 50}}
CACHE_READ_SHARE = 0.10  # applied to every model
```

**Comment 1, on `CACHE_READ_SHARE`.** The value 0.10 is correct for Claude Mythos 5, whose prompt caching reads cost $1 per million tokens. It is wrong as a global constant, because the share is 2.5% on Claude Mythos 5.2 and 5% on Claude Opus 5.6. Move it into each model's entry.

**Comment 2, on missing rates.** Claude Mythos 5 also charges $12.50 for a 5-minute cache write and $20 for a 1-hour cache write, and Batch API requests get 50% off input and output. Add these, with a link to https://platform.claude.com/docs/en/about-claude/pricing. That Pricing page is the full price list, and it covers both prompt caching rates and batch discounts.

**Comment 3, on the key.** The string `claude-mythos-5` matches the Claude API, but a lookup with the Amazon Bedrock ID, `anthropic.claude-mythos-5`, finds nothing in this table. Before choosing keys, consult "Model IDs and versioning" (https://platform.claude.com/docs/en/about-claude/models/model-ids-and-versions), which describes the workings of IDs, aliases and pinned snapshots.

**Comment 4, on the author's question about Claude Fable 5.** Its prices are the same as those of Claude Mythos 5, so the numbers can be reused. If each entry gains a link for safety evaluations and deployment decisions, both point to one place, since the two models share the system card at https://www.anthropic.com/claude-fable-5-mythos-5-system-card.